**`outcome_id` and `processed_at` on an echoed outcome event**

`outcome_id` and `processed_at` are two fields that appear when Claude Managed Agents (beta) echoes back a `user.define_outcome` event, the event that defines an outcome for a session. The client sends `description`, `rubric` and, optionally, `max_iterations`. The echoed version of the event comes back with `outcome_id` and `processed_at` on it, so these two values are read from the echo.